The Claude Console lets you view and edit memories from self-hosted Claude Managed Agents sessions (beta) the same way it does for cloud sessions. Memory versions and redaction also carry over unchanged, even though your own worker downloads and syncs the stores. In the session's event stream, the agent's reads and writes of memory files are recorded as ordinary tool events.